**Support reply: wrong tool chosen, 120 tools, running on AWS**

*The question:* "Our Python agent exposes 120 tools and calls Amazon Bedrock's bedrock-runtime through the Converse API. It increasingly picks the wrong tool. What can we change?"

*The reply:* A catalog of that size is past the point where trouble is expected, since Claude's tool selection degrades beyond 30–50 available tools. The tool search tool, offered on Claude 4.5 and later models, addresses this. Claude searches the catalog and loads a small, relevant set when needed, which keeps accuracy high even at thousands of tools.

Your current API is an obstacle, however. On bedrock-runtime, tool search is reachable through InvokeModel and is unavailable through Converse. Beyond that route, the feature is stable on Amazon Bedrock, Claude Platform on AWS, the Claude API, Microsoft Foundry, and Claude Models on Google Cloud in both its Anthropic managed and Google managed forms.

Existing definitions need only a small edit. After adding a tool search tool to the `tools` list and leaving it non-deferred, mark each tool that should load on demand. In the Python SDK's dictionary form, that is one added key, level with `name`, `description` and `input_schema`:

```python
{
    "name": "get_weather",
    "description": "Get the weather at a specific location",
    "input_schema": {
        "type": "object",
        "properties": {"location": {"type": "string"}},
        "required": ["location"],
    },
    "defer_loading": True,
}
```

While editing, reread the wording of each definition. Searches cover descriptions, argument names and argument descriptions in addition to tool names, so this tool can be matched by "weather" or by "location".